**Who gets to revoke the key in Enterprise Frontier Safeguards?**

Quick one. Platform serving customers on Claude Platform, with Enterprise Frontier Safeguards (EFS). Is key revocation up to me or up to my customer?

**Answer:** It depends on who holds the key. In EFS, the holder of a key can revoke it for the traffic that uses that key. If your platform holds the key, revoking it is in your hands. If your customer holds a key of their own, they can revoke it for the traffic that uses it. That is why a customer who needs the ability to revoke their key is one of the cases for setting up a customer-held bucket and key.